**Shouldn't my pre-warmed clone be shallow to save time?**

*From CI habit I cloned with `--depth 1` and set `CLAUDE_RUNNER_FETCH_DEPTH`, figuring the runner's fetches would stay small. Sessions on older branches are slow anyway.*

That habit backfires here. Build the pre-warmed clone for a Claude Code self-hosted runner (public beta on Team and Enterprise plans) without `--depth`; `--single-branch` is fine to use or omit. The runner never passes `--depth` when it fetches into a clone that has an `origin` remote, even with `CLAUDE_RUNNER_FETCH_DEPTH` set. With a full clone, each session downloads only the commits the clone lacks. With your shallow clone, a session on a branch that forked before the clone's oldest commit downloads that branch's whole history, which matches the slowness you're seeing.